# Design note: controlling unprompted MCP activity in Code sessions of Claude Desktop on 3P

**Problem.** Two features let MCP activity in a Code session continue without a click from the user, and we need to know where each is controlled.

**Background jobs.** From Claude Desktop 19.28495.1, a tool belonging to a remote server that Claude Desktop connects may run as a background job. Claude finishes its turn, then opens a new one by itself when the job ends. The switch is in Claude Code managed settings: `CLAUDE_CODE_DISABLE_MCP_TASKS` with the value `1`, under `env`.

**Widget tool calls.** A server that Claude Code connects itself, on the device or in WSL, can return an MCP App, an interactive widget. On Claude Desktop 20.3155.0 or later that widget can call its own server's tools unclicked; older versions give it no tool access. Claude Code evaluates each call against its permission rules, the session's permission mode, and our hooks, so anything a rule or the mode permits runs without a prompt. A deny rule in Claude Code's managed settings blocks a tool, and an ask rule makes Claude Code ask before every call.

**Widget network reach.** The key `allowedEgressHosts` governs this. The widget loads only from public websites that it names and the key allows, and it can stay blank if it needs another host. With the key unset, it loads from no website where that turns on the sandbox, but from every public website it names on a device with only the local configuration file.

**Rollout risk.** New managed settings can replace the policy that Claude Desktop supplies to Claude Code, including the sandbox, or end WSL sessions. We follow "Add a key to Claude Code managed settings", especially on any device or WSL distribution that has no managed settings yet.